**Auto mode in Claude Code suddenly reported its model as temporarily unavailable. Does that mean my account lost access to auto mode and I need to change some setting?**

No. A transient failure of the auto mode classifier, the model that decides whether an action can be approved automatically, has nothing to do with auto mode eligibility, and your settings can stay as they are. Retry after a few seconds. Claude receives the same message you do and usually tries again by itself. If the retries keep failing, carry on with read-only tasks for a while and return to the blocked action later.